A vice president assembling a board pre-read asks for a profile of a software target and wonders how long it will run. With the Corp Dev (Corporate Development) template of the S&P Global plugin's tear-sheet skill, the target is 2 pages.

The template lets the profile fill both pages, provided the content is substantive, since Corp Dev teams are comfortable with denser profiles and won't penalize a second page. The limit comes at the third page: the tear sheet must not spill onto it unless the user explicitly requests a longer format. If the vice president says nothing about length, content that overruns is trimmed back to two pages following the template's cut order. If she wants a fuller document for the board, she has to ask for the longer format outright.